The five levels of the Zoom Video SDK object hierarchy each have a use, as set out in the Zoom plugin's singleton hierarchy guide for Windows. Level 1 applies after SDK init and controls your own streams. Level 2 applies after session join and gives session info. Level 3 yields user objects, Level 4 subscribes to video or share, and Level 5 receives raw frames.

```cpp
sdk->getVideoHelper()->startVideo()          // Level 1
sdk->getSessionInfo()->getMyself()           // Level 2
session->getRemoteUsers()                    // Level 3
user->GetVideoCanvas()->subscribeWithView()  // Level 4
pipe->subscribe(res, myDelegate)             // Level 5
```